# Worked example: reading a `key` call from the computer toolset

The block below follows `BetaComputerKeyToolUseBlock`, the type that the Claude API's beta Messages reference defines for the computer toolset's `key` action.

```json
{
  "type": "tool_use",
  "id": "call_01",
  "name": "key",
  "toolset_name": "computer",
  "input": {
    "text": "Page_Down",
    "repeat": 3
  }
}
```

**Step 1: the outer fields.** The `type` of `"tool_use"` and the `toolset_name` of `"computer"` are common to the toolset's blocks, including those for `double_click`, `hold_key` and `left_click_drag`. The `id` here is an example value, and it satisfies the pattern `^[a-zA-Z0-9_-]+$`. The `name` identifies the action, and the action determines what `input` contains.

**Step 2: the key.** For `key`, the input type is `BetaComputerKeyInput`, and its `text` string is the key or key-combination to press. "Page_Down" is one of the supported common names, along with "Page_Up", "Home", "End", "Up", "Down", "Left", "Right", "Return", "Tab", "Escape", "Delete" and "BackSpace". Key names are case-insensitive, so "page_down" names the same key.

**Step 3: the count.** A `repeat` of 3 asks for three presses. The field is optional, accepts a number or null, defaults to 1 and allows values from 1 to 100.

**Step 4: the missing field.** This block has no `caller`, which is valid because the field is optional. When present, it is a `BetaToolUseCaller` saying whether the model invoked the call directly or a server tool did so on its behalf.

A combination changes only the input. Modifiers are attached with "+", as in "alt+Tab", "ctrl+shift+Escape" or this single press:

```json
{ "text": "ctrl+s" }
```